Commit access to a repository amounts to the power to instruct an agent that mounts it. With Claude Managed Agents (beta), a skill added or changed by a compromised dependency, an external pull request that got merged, or a contributor is loaded unreviewed when a session starts. Its instructions can then act through `bash`, `web_fetch` and other session tools. Two precautions follow: restrict mounts to trusted repositories, and inspect `.claude/skills` before mounting one that takes contributions from outsiders. A mounted GitHub repository is, for this reason, part of the agent's trust boundary.